In the Messages API and in Managed Agents, PDF support needs no activation, because it is always on. The feature, which lets Claude work with the text, charts, tables and pictures in a PDF, is available on every Claude model. What can vary is the platform. Amazon Bedrock, Amazon Bedrock (bedrock-runtime) and Claude Models on Google Cloud (Google managed) take base64 sources only, and Microsoft Foundry needs a Hosted on Anthropic deployment for `file_id` sources.